Someone whose admin manages plugins may find that a plugin isn't available yet, and that does not block building variance slides in Claude Cowork: the prompt that asks for headline, drivers and outlook pages runs with no plugin installed. What the optional add-on contributes is built-in knowledge of reading a variance table and framing it for executives, along with eight close-week skills, `/financial-statements` among them. That add-on is the Finance plugin.